A vending-machine operator's pipeline signs in through federation with `org:admin` as its only OAuth scope. It handles organization setup in Terraform, but the new organization webhook step won't work, and adding a workspace ID to the provider block made matters worse.

The Anthropic Terraform provider classes this token as an organization-level credential, so its block can't set `workspace_id`. The token is still tied to a workspace, unlike a login with only `org:admin`. A federation token gets that workspace from its rule or, when the rule covers several workspaces or all of them, from the profile file's own `workspace_id` setting.

For the token to manage organization webhooks, that workspace must be the organization's default workspace. The operator removes `workspace_id` from the provider block and makes the rule, or the profile file's setting, point to the default workspace.